**If I start a chat with Claude on my laptop, can I keep going on my Android phone later?**

Yes. Anthropic says the Claude Android app works just like Claude on iOS and the web, and one of the features it lists is multi-platform support. That feature lets you pick up and continue conversations with Claude across the web, iOS and Android apps. A conversation you begin in the browser on your laptop can be continued in the Android app, and the same holds between an iPhone and an Android device. Anthropic described this in its July 16, 2024 announcement of the Android app.